Which kind of move a legacy system needs determines the build command to run in Anthropic's code-modernization plugin for Claude Code. A team staying on its technology but wanting a newer version runs `modernize-uplift <name> [source-version] [target-version]`. A team switching technology module by module, with the old system still running, uses `modernize-transform <name> [module] [target-stack]`. A team wanting a new architecture uses `modernize-reimagine <name> [target-vision]`. The plugin's plan recommends one of the three. The plugin is distributed through the `claude-plugins-official` marketplace.